**`embedding_model.encode` for the whole tool library**

`embedding_model.encode` embeds every tool in a single batch in the Claude Cookbook's Python recipe "Tool search with embeddings". Here `embedding_model` is SentenceTransformer's all-MiniLM-L6-v2, `TOOL_LIBRARY` is the list of tool definitions, and `tool_to_text` converts one definition into readable text.

```python
tool_texts = [tool_to_text(tool) for tool in TOOL_LIBRARY]
tool_embeddings = embedding_model.encode(tool_texts, convert_to_numpy=True)
```

The first line builds one string per tool and the second turns all the strings into vectors. all-MiniLM-L6-v2 returns normalized embeddings by default.